Matching on prompt wording is how a wine importer's developer currently guesses which Cowork conversations came from the Monday inventory job that runs on a schedule in the cloud. The guess fails whenever someone edits the job's instructions.

The Compliance API identifies these runs directly for Claude Enterprise organizations. A run of a Cowork cloud scheduled task appears as a remote session, meaning a session in the cloud, with the same owner as the task. The session's `scheduled_task_id` field identifies the task whose run started it. The developer calls the remote session list endpoint with a Compliance Access Key carrying `read:compliance_user_data` and groups the results by `scheduled_task_id`. The same endpoint returns owner, organization, status, timestamps and `product_surface`.

Claude Code cloud scheduled tasks behave differently: their runs usually aren't returned, except a run that belongs to a project in the new projects experience.